**Decision guide: does the Listen Labs plugin fit a research workflow?**

The Listen Labs plugin is offered in the Claude marketplace, and its listing has an "Add to Claude" button. The questions below help a researcher judge whether it matches their work.

*Are the studies in Listen Labs?* The plugin works with a user's Listen Labs studies. Its tagline reads "Analyze user insights from Listen Labs," so it suits someone whose user research is held there.

*Is the task one that the listing names?* From within Claude, a user can surface analysis insights, review how a study was designed, pull the response data, and browse their studies. A researcher who needs one or more of these four things has a task that the plugin covers.

*Is the goal to synthesize qualitative findings?* The listing presents the plugin as a way to "Make Listen Labs a native part of your research workflow," and describes "an AI-powered research assistant that helps you synthesize qualitative findings faster, with deeper insight." These words are the listing's claim, and they point to qualitative synthesis as the intended use.

*Do the tools match the job?* A tool is a named operation that the plugin gives Claude, and this plugin has five: `search_across_studies`, `get_study_analysis`, `get_response`, `get_study_responses` and `list_studies`. A researcher can compare these names with the work at hand. Someone who wants to look through several studies will find `search_across_studies` among them, and someone interested in responses will find both `get_study_responses` and `get_response`.